**My caching helper walks the message history and stamps `cache_control` on the last block of each assistant turn. Sometimes that block is thinking. Is that OK on the Claude API?**

Change the helper so it skips thinking blocks, because a thinking block can't have `cache_control`. You lose nothing by skipping them. A cache breakpoint covers the content that comes before it, so any thinking block that sits ahead of a later breakpoint is cached along with everything else in that stretch. A breakpoint on a following tool result or user text block, for instance, takes in the thinking before it.

Budget for one more thing: whenever those cached thinking blocks are read, they count as input tokens, even though the response never shows them to you again.